A backup-monitoring agent for a small hosting company asks Claude to check disk usage. The developer switched from a hand-written shell tool to `bash`, saw a `tool_use` block arrive, and waited for output that never came.

`bash` is an Anthropic-schema client tool on Claude Platform, in the same category as `memory`, `text_editor`, `computer` and `browser`. Anthropic publishes the schema for these tools, but running the operation remains the application's job. The agent must take the arguments from the `tool_use` block, run the command on its own machine, and return the output in a `tool_result` block on the next request. The switch was still worthwhile for another reason: the schema is trained-in, so Claude calls the tool more reliably and recovers from errors more gracefully than with a custom tool doing the same thing.